**Q: Can model processing for Claude Science requests be limited to the United States, and does any plan get that?**

The control is called US-only inference, and it is available on usage-based Enterprise plans. With it enabled, model inference for Claude Science requests, meaning the step where Claude processes a request and produces its response, runs in the United States. It works for Claude Science the same way it works for your organization's other Claude apps.

Setup is described in the Claude support article "Enable US-only inference." The standalone Claude Science desktop app has closed, with Enterprise access ending on January 8, 2027, and Claude Science is now in Claude.